Last week someone on Priya's team adjusted how their coding agent was configured, and nobody checked the results until a reviewer noticed odd output days later. Her current workaround is a calendar reminder to spot-check the agent once a month, which misses changes made between checks.

The AI-native SDLC playbook, a Claude Academy course on bringing Claude into each stage of the software development lifecycle (SDLC), ties checking to change instead of to the calendar. In the playbook, evals, meaning evaluations of the agent, rerun whenever the agent's setup changes. The course explains how this works as one of its learning goals. To run the plays, Priya should be comfortable in Claude Code day to day and have a Git repository and CI pipeline she is allowed to change.